**Q: My documents come and go. How can my MCP server tell clients which ones exist right now?**

Build the list on demand. The Node/TypeScript guide in the mcp-builder skill of Anthropic's anthropics/skills repository shows `server.registerResourceList()` for listing available resources dynamically, resources being data that a server exposes by URI. You give it an async callback that returns an object with a `resources` array, and each entry carries a `uri`, `name`, `mimeType` and `description`. The guide covers v1 of `@modelcontextprotocol/sdk` and should be used only by projects that already depend on v1.

```typescript
server.registerResourceList(async () => {
  const documents = await getAvailableDocuments();
  return {
    resources: documents.map(doc => ({
      uri: `file://documents/${doc.name}`,
      name: doc.name,
      mimeType: "text/plain",
      description: doc.description
    }))
  };
});
```